After adding an AI assistant to the repository for her nonprofit's donation site, Grace left a comment asking for help and got no reply. She wants to know what actually makes the assistant start working.

Claude Code Action's first step, which its documentation calls trigger detection, listens for two signals. One is a comment containing the trigger phrase, which is `@claude` by default. The other is the assignment of an issue to a specific user. If Grace's comment lacked the phrase, it did not match the comment trigger. With the default phrase, she can write a comment like this one:

```
@claude why does the donation form reject valid amounts?
```

Once triggered, Claude gathers context from the issue or pull request and then answers or makes changes.